Ravi, a proposal writer at an engineering consultancy, asks Claude to overwrite a Word document in SharePoint with a revised draft. Claude read the document a minute earlier, yet the replacement is refused. He knows the document's label isn't among those his company blocks.

His organization is on a Claude Enterprise plan, and an Owner has chosen Microsoft Purview sensitivity labels for the Microsoft 365 connector to block. With that in place, the connector refuses to read or change a file or email that has a blocked label. It does the same when it can't determine the label.

Replacing content follows a stricter rule: the connector refuses to replace the content of a file when Microsoft reports any label on it, blocked or not. That explains Ravi's case. The document is readable because its label isn't blocked, but carrying a label at all rules out replacement.